**`video-sdk-api.md` in the Zoom plugin**

`video-sdk-api.md` is a reference file in the `rest-api` skill of the partner-built Zoom plugin for Claude, kept in the anthropics/knowledge-work-plugins repository. It calls itself the "Authoritative endpoint inventory for Video SDK" and says it mirrors the official Zoom API Hub OpenAPI document for that product area. Its HTTP methods and paths are generated from the `paths` object of that document, which is published at:

```
https://developers.zoom.us/api-hub/video-sdk/methods/endpoints.json
```